**Since teachers only ever see the Word documents, I assume Claude should clean up the leftover HTML and JSON after rendering a differentiated lesson. Correct?**

That assumption is mistaken. The k12-lesson-differentiation skill in the anthropics/k12-teacher-skills repository tells Claude to render straight into `$OUTPUT_DIR`, the output directory passed to `scripts/render_all.sh`, and to leave everything the script writes in place. That includes the `.html` files and `differentiation.json`, which the skill calls working files. It's true that the teacher only sees the Word documents, but later revision turns re-render from those working files, so they have to remain in the output directory.